The `content` list of the user message holds two blocks in a PDF request for Claude's Message Batches API. A `document` block comes first, and its `source` has three fields: `"type": "base64"`, `"media_type": "application/pdf"` and `data`, the encoded file. A `text` block with the prompt follows it. In Python, with `pdf_data` as the base64 string:

```python
{
    "role": "user",
    "content": [
        {
            "type": "document",
            "source": {
                "type": "base64",
                "media_type": "application/pdf",
                "data": pdf_data,
            },
        },
        {"type": "text", "text": "Extract 5 key insights from this document."},
    ],
}
```